`Anthropic.Beta.Sessions` is the namespace of the TypeScript SDK (`@anthropic-ai/sdk`) that holds the event types for Claude Managed Agents sessions, a beta API. Three of its types describe tool call events: `BetaManagedAgentsAgentCustomToolUseEvent`, `BetaManagedAgentsAgentToolUseEvent` and `BetaManagedAgentsAgentMCPToolUseEvent`. It also contains `BetaManagedAgentsEventParams`, for an event that the client sends, and `BetaManagedAgentsStreamSessionEvents`, for an event that arrives on the session stream.

```typescript
type ToolCall =
  | Anthropic.Beta.Sessions.BetaManagedAgentsAgentCustomToolUseEvent
  | Anthropic.Beta.Sessions.BetaManagedAgentsAgentToolUseEvent
  | Anthropic.Beta.Sessions.BetaManagedAgentsAgentMCPToolUseEvent;
```